**Q: US Data Zone Standard plus Hosted on Anthropic for Claude in Foundry. Valid combination?**

It isn't. Claude in Microsoft Foundry is offered in two deployment types, Global Standard and US Data Zone Standard, and the hosting option you choose when configuring the deployment determines which ones you can use:

- **Hosted on Azure** supports Global Standard and US Data Zone Standard.
- **Hosted on Anthropic** supports Global Standard only.

A US Data Zone Standard deployment therefore requires Azure hosting. That also narrows your model choice, because Hosted on Azure offers only some Opus, Sonnet, and Haiku models. A model hosted only on Anthropic can be deployed as Global Standard but not as US Data Zone Standard.